**Phase 2 of competitive-analysis: outline approval**

Phase 2 of the `competitive-analysis` skill in anthropics/financial-services begins with a bolded rule: "Do not create slides until the outline is approved." Claude is to propose slide titles with one-line content notes and get the user's yes. The skill reasons that a competitive deck is 10-20 slides of interlocking content, which makes rebuilding expensive and the outline the cheap point to iterate. It suggests the `ask_user_question` tool for structural decisions: which positioning visualization to use (2×2 matrix, radar or tier diagram) and how to group competitors (by business model, segment or posture).